A developer at a video studio runs a Model Context Protocol (MCP) server whose rendering jobs take several minutes. Users want partial results as they arrive and a way to change direction halfway through, and a single request followed by a single reply fits poorly. He wants to know whether the protocol's maintainers are working on this.

They are. Agentic Messaging Primitives is the first priority area on the MCP roadmap last updated 2026-11-16. It covers messaging beyond request and response: work that runs for minutes, servers that push, results that stream, and steering work mid-flight. Core Maintainers Caitie McCaffrey, Clare Liguori and Peter Alexander are responsible for it, and he can reach them on Discord to contribute. The roadmap reflects current thinking, so items in this area may change or be deferred.